Finding out who is away this week, checking a colleague's remaining PTO (paid time off), filing a time off request, or approving one are all tasks a user can give to Claude when BambooHR is connected. The BambooHR listing in the Claude marketplace describes these abilities, and it mentions clearing a backlog of time off requests as one situation where they are useful.